A technical writer is drafting an internal guide to the integrations his colleagues can add to their AI assistant. For the one that reaches the company's identity platform, he needs the exact tool names so that the guide matches what the integration provides.

The WorkOS connector for Claude, the official connector for managing a WorkOS workspace in plain language, provides four tools:

```
list_operations
mutate
query
whoami
```

He should copy the names exactly as written, all in lowercase, with an underscore in `list_operations`. The guide can note that the tool list is short while the coverage is wide: the connector reaches 300+ operations spanning the WorkOS platform, lets Claude query data and take administrative action, and lets Claude list the supported operations and their inputs.